To find where consecutive Claude API requests stopped matching and lost the prompt cache, one method is comparing their payloads, which remains the fallback on platforms lacking a built-in tool. Where the platform offers it, try cache diagnostics first, since no payloads need to be logged. Every request carries a `diagnostics` object that chains it to the one before: `previous_message_id: null` at the start, then the `id` of the preceding response. The point of divergence comes back in the `diagnostics` object of the response.